# How to add a use case registry entry in the AI Governance plugin

These steps apply to `ai-governance-legal`, the AI Governance plugin in Anthropic's claude-for-legal repository. The use case registry is the part of the plugin's practice profile that lists AI use cases as approved, conditional or never, together with each entry's conditions. It sits beside settings such as risk posture (conservative, middle or aggressive) and the regulatory footprint, which covers the EU AI Act, state AI laws and sector regulators in scope.

1. Run `/ai-governance-legal:customize`. As its argument you can give the section name or describe the change you want. The skill is also intended for requests like "update my profile", "edit my config", "tune my playbook", "customize" or "change my [thing]".
2. Review the current value, which the skill tells Claude to show first.
3. Supply the new entry when asked, stating whether it is approved, conditional or never, along with any conditions.
4. Read the explanation of what changes downstream. According to the skill, `/use-case-triage` will match against the new entry on its next run.
5. Confirm. The skill has Claude write to the config only after that confirmation.
6. Re-run any existing AI impact assessments (AIAs) that should reflect the new posture. The skill states that existing AIAs are not rewritten.

If you have further edits, the skill has Claude take them one at a time, confirming each before the next and not repeating the whole cold-start interview.